The 1M-token context window of Claude Opus 4.7 holds roughly 555k words, or about 2.5M Unicode characters. Those estimates are for the current tokenizer, the component that splits text into tokens, which was introduced with Claude Opus 4.7. Models that came before it fit about 750k words in 1M tokens. Since fewer words fit in the same number of tokens, a given text takes up more tokens on the current tokenizer than it did on those earlier models.